**Helm user here: are chart values the whole story?**

*I've deployed dozens of Helm charts on Kubernetes, so I figured configuring a Claude Enterprise MCP tunnel means editing values and nothing more. Am I missing a category?*

One: proxy settings. Configuration for an MCP tunnel in Claude Enterprise covers proxy settings as well as chart values, and Anthropic's "Configuration" reference documents the two together. The proxy is the part of the tunnel stack that connects to your MCP servers and that the server certificate identifies to Anthropic.

Some items are handled in claude.ai instead. An Owner or Primary Owner creates the connect tokens and setup tokens there and selects their lifetimes, and each token works for one tunnel.